**Read the files, not only Claude's chat summary**

Once Claude has written your interview answers into files, leave the chat and inspect the files directly. Mac users go through Finder, Windows users through File Explorer, and anyone storing them in Google Drive or another cloud drive uses the browser. A lost folder is solved by asking Claude, "Where exactly did you save my files? Give me the full location." This check is a step in "Let Claude interview you," from the beta Claude Academy course AI Fluency for Scientists.